When is a month's project spend safe to treat as settled? For the beta project and project tag reports of Claude Platform's Usage and Cost Analytics API, which use the header `analytics-usage-cost-2026-08-24`, there is no set day on which that happens. Figures for a month that has ended may still move. A finance script might wait until the refresh timestamp passes the last day of the month and confirm that the rows sum correctly, yet the month may still be missing usage or cost. That timestamp is the `data_refreshed_at` field returned beside `data`.